A mobile developer describes a refactoring job to Claude in one conversation and wants some of the pieces carried out on her own laptop. Her company, on a Claude Team plan, has turned on the new version of projects, yet nobody has touched the Claude Code settings.

The missing setting is Remote Control. In the new version of Claude projects, a public beta on Team and Enterprise plans, Claude starts a thread for each piece of work. For threads to run on a user's own computer, Remote Control must be on in Organization settings > Claude Code. It's off by default on both Team and Enterprise plans.

She should ask for Remote Control to be turned on in Organization settings > Claude Code so that her project's threads can run on the laptop.